**Reference table: what a hillclimb/v2 report assumes when a field is missing**

Most fields in `state.json`, the file that carries hillclimb eval results from an adapter to the renderer of `report.html`, may be left out. The adapter reads a run directory and the renderer draws the report. For some omitted fields the `hillclimb/v2` schema supplies a fallback value, and that fallback is sometimes wrong for your eval.

| Omitted field | What the report uses |
|---|---|
| `Metric.label` | The metric's `id`, the required key used in `scores{}` |
| `Metric.scale`, kind `"binary"` | 1 |
| `Metric.scale`, kind `"float"` or `"judge"` | 10 |
| `Metric.better` | `"higher"` |
| `perf_fields` | `cost_usd`, `in_tokens`, `out_tokens`, `web_searches`, `tool_calls`, `latency_s` |
| `summary.best_variant` | The last entry of `variants` |

**Labels.** The legend has limited width and cuts long text with an ellipsis. Give a metric with a long `id` a `label` of 14 characters or fewer.

**Scale.** This number is the upper bound of the raw score range. A rubric that tops out at 5 or at 100 must state that bound explicitly.

**Direction.** `better` drives how deltas are coloured. Its only values are `"higher"` and `"lower"`, so a metric that improves by shrinking needs `"lower"`.

**Runtime columns.** To show a different set, write `perf_fields` into `.claude/hillclimb/<flow>/_state.json`. The built-in adapter passes that field through, along with `metrics`, so no custom adapter is required.

**Winner.** The fallback depends only on position in the array. If the final round regressed and an earlier one was better, name the earlier variant's id in `summary.best_variant`. Position also matters at the other end, because the first variant is treated as the baseline.